After each unattended Claude Code job, Fatima, a site reliability engineer, reads through Claude's prose output hunting for hints that something was blocked. She would prefer a machine-readable record that her monitoring script can parse.

Claude Code provides one when a `claude -p` run combines `--permission-prompts none`, which denies calls that still need approval instead of waiting for an answer, with `--output-format stream-json`. Denials then show up in two places. During the run they appear in the stream as `permission_denied` system messages. At the end, the final result message lists them in `permission_denials`.

Fatima's script can watch for `permission_denied` messages to log refusals as they happen, or read `permission_denials` from the final result message to report everything that was refused in that run.